Runtime code for Claude Managed Agents (beta) needs a stored agent ID to load before it calls `sessions.create()` on each run. One correct way to produce that ID starts with writing the agent's definition in a file and keeping the file under version control. A sync step then records the agent's ID in `claude-lock.json`. The command that performs the sync is `ant apply`, part of the `ant` CLI.